# Stopping feature-flag fetching in Claude Code while telemetry stays on

To make Claude Code run with each feature flag at its built-in default, and to do so without turning telemetry off, stop the flag fetching on its own. Claude Code 2.1.319, released November 6, 2026, provided an environment variable for exactly that purpose: `CLAUDE_CODE_DISABLE_FEATURE_FLAGS`. The built-in defaults apply to all flags once fetching is disabled.